**Decision guide: keep or revert a preserved-thinking fix**

This guide covers code changes meant to stop a Claude API harness from editing conversation history on models with preserved thinking, such as Claude Mythos 5.1 and Claude Fable 5.1. Such edits invalidate later `thinking` blocks.

Three instruments supply the evidence. The pair diff is the output of `prefix_diff.py` on a conversation's first-break pair, the consecutive requests where history first changed; it shows one attribution line per edit. The replay probe resends a slice, a fixed set of test conversations, and reports breaks. The quality eval, if you have one, scores the product's output.

Use them in that sequence. Check the pair diff first. When the first-break pair is clean, run the probe on the same slice, and compare two figures with the last state you kept: the share of conversations that break, and the turn of the first break. Rerun the eval when it exists and the change is of a kind that affects behavior.

Then decide:

- **The attribution line goes to MATCH.** Keep the diff.
- **The line clears but the eval moves.** Record the result and revert the diff. A change made for safety is the exception: it is recorded and stays.
- **The pair diff shows no difference.** Either the slice missed the changed path and needs more conversations that reach it, or the cause was misdiagnosed.

All of these judgments are made over the slice. A single conversation that improves or worsens is never grounds to keep or revert a fix.